# Worked example: adding an alert topic to the riv2025-long-horizon-coding-agent-demo stack

The AWS CDK stack in the archived repository anthropics/riv2025-long-horizon-coding-agent-demo ships with three monitoring pieces: a CloudWatch log group for container logs with configurable retention, CloudWatch alarms on CPU and memory utilization, and Container Insights for detailed ECS metrics. Its infrastructure README shows how to extend this by creating an SNS topic for alerts and attaching it to the memory alarm.

**Edit the stack.** Resources are changed or added in `lib/claude-code-stack.ts`. The README's example adds this code:

```typescript
// Example: Add SNS topic for alerts
const alertTopic = new sns.Topic(this, 'AlertTopic', {
  topicName: `${projectName}-${environment}-alerts`,
});

// Update alarms to use the topic
memoryAlarm.addAlarmAction(new cdk.aws_cloudwatch_actions.SnsAction(alertTopic));
```

The first statement creates the topic and builds its name from the project name and the environment. The second registers the topic as an action of `memoryAlarm`.

**Preview, then apply.**

```bash
cdk diff
cdk deploy
```

`cdk diff` compares the deployed stack with the current state, so the change can be inspected before it is made. `cdk deploy` applies it.

**Other commands on the README's list.** `cdk list` lists all stacks, and `cdk synth` shows the synthesized CloudFormation template. `cdk destroy` destroys the stack, and the README attaches a warning to it because it deletes resources.

The same three steps of editing the file, running `cdk diff` and running `cdk deploy` apply when an existing resource is changed.